**`claude agents` lists every session I have. Can I narrow it to one project?**

Pass the `--cwd` flag with a directory path:

```
claude agents --cwd <path>
```

Claude Code 2.1.141, released May 13, 2026, added this flag to scope the session list to a directory. The `claude agents` command opens agent view, the single list of all Claude Code sessions (running, blocked on you, or done) that launched as a Research Preview in 2.1.139 on May 11, 2026. Replace `<path>` with your project's folder and the list is limited to that directory.